**Same commit, different results on two laptops**

Two developers of a hiking-trail guide run identical Python code that lists map files through `client.beta.files`. One gets `has_more` and `last_id`; the other gets `next_page`, and the paging code breaks.

Their Anthropic SDK versions differ, and the version determines which shapes the Files API's beta namespace uses. Before Python 1.2.0, it sends the `files-api-2025-04-14` header and its types match that beta, with lists shaped `{ data, has_more, first_id, last_id }`. From 1.2.0, it drops the header and returns the same shapes as the stable `client.files`, such as `{ data, next_page }`, under `Beta`-prefixed type names. Other SDKs have their own cutoff, for example TypeScript 0.122.0.

Code that depends on the older types should stay on an earlier release until it has migrated off them, so the team pins a version below 1.2.0 for now.